Blackthorn Forge MCP, Blackthorn's MCP server for Salesforce events, contains what Blackthorn calls an "escape hatch" for anything its other tools do not cover. It consists of two tools. One is a query tool for SOQL, Salesforce's query language, and it is SELECT-only and LIMIT-enforced. The other is an object-describe tool for Salesforce objects.